# Worked example: watching a pull request with a dynamic `/loop` in Claude Code

A developer has opened a pull request and expects bursts of CI results and review comments followed by quiet stretches. A fixed cadence suits neither phase, so she runs Claude Code's `/loop` skill with a prompt and no interval:

```text
/loop check whether CI passed and address any review comments
```

**Version check.** Her team uses Amazon Bedrock. Dynamically chosen intervals work on every provider, but on Bedrock they require Claude Code v2.1.248 or later. That minimum also applies on Claude Platform on AWS, Google Cloud's Agent Platform, and Microsoft Foundry, and when feature-flag fetching is turned off. It covers `/loop`'s built-in maintenance prompt too.

**Pacing.** After each iteration Claude selects a delay somewhere from one minute to one hour, based on what it observed. While the build is finishing and reviewers are active, the waits are short. Once nothing is pending, they lengthen. Every iteration ends by printing the chosen delay and the reason behind it.

**A possible shortcut.** If the Monitor tool is available in her session, Claude may use it directly for this dynamic schedule. Monitor runs a background script and streams back each line of output. Polling is avoided entirely, and the result is often more token-efficient and more responsive than re-running the prompt.

**Cleanup.** When the PR merges, she asks Claude to cancel the loop. That works because a dynamically scheduled loop shows up in the scheduled task list, where Claude can list or cancel it on request. Left running, the loop would expire 30 days after it started.